Partway through a Claude Code conversation in the terminal, you can hand it over to your phone or a browser and keep the history so far. Type the Remote Control slash command in that session, `/remote-control` or its short form `/rc`. Text after the command becomes the session's title, so `/remote-control My Project` names it "My Project". You can't use `--verbose` here.

```text
/rc
```